`ant apply` belongs to the Anthropic CLI (`ant`) and is the recommended way to hold Claude Platform resources as files under version control. Six kinds of resources are covered by this recommendation: agents, environments, skills, memory stores, vaults and deployments. A developer who wants any of them kept in a repository as files should choose this command.